**SDK tracing or API tracing for Managed Agents? Which sees what?**

*Experienced with OpenTelemetry, new to Claude. I'd like the dividing line in one paragraph.*

The line runs between your side and the API's side. OpenTelemetry API tracing covers the Managed Agents session and what the agent does in it, including model requests and the tools that the API runs. SDK tracing, where the Anthropic SDK emits spans in your application, covers the client: the requests that your code sends, such as events sent to a session. In the Python, TypeScript, and Go SDKs, it also covers tools that the session tool runner or a self-hosted sandbox's environment worker runs. A request's SDK span and API span have the same name, so tell them apart by span kind or `service.name`.